After enabling web search in a hiking-conditions bot, its developer starts writing a handler to perform each search Claude requests and send the findings back, the way the bot already does for its own trail-database tool.

That handler is unnecessary. Web search is a server tool on the Claude API, meaning the API executes it internally. The call shows up as a `server_tool_use` block, which, unlike a client `tool_use` block, needs no `tool_result` from the developer. Its result block, `web_search_tool_result` for web search, follows in the same assistant turn and is paired with the call by `tool_use_id`.

One case differs. If Claude calls the trail-database tool at the same time, the `server_tool_use` block arrives without its result and the response ends with `stop_reason: "tool_use"`. The API runs the search once the next request returns the client `tool_result` blocks.